The `anthropic_beta_organization_webhook` resource in the Anthropic Terraform provider has three read-only attributes besides `state` and `disabled_reason`. `id` is the ID of the webhook endpoint, `created_at` is when the endpoint was created, and `updated_at` is when it was last changed. All three are strings, and the two timestamps use RFC 3339 format.